On Claude Platform on AWS, `external_key_id` in the Anthropic Terraform provider's `anthropic_workspace` resource takes the key's ARN when the customer-managed key is an AWS KMS key. The organization's own key must be a single-Region key in the same Region as the Workspace. If the key lives outside the Workspace's AWS account, it can be attached only by updating an active Workspace. The platform validates the key against the Workspace at attachment, so a key-policy problem is reported as an error on that request.